A chief financial officer weighing an AI pilot asks what a single first project could return, in hours and in staff sentiment. Anthropic's case study on Armanino lists the expected benefits of the firm's first Claude-powered use case, the document request explainer, which writes notes telling clients why a document was rejected. The expected figures were a 65% reduction in time spent writing rejection notes, a 60% decrease in the need for follow-up clarifications, and thousands of hours saved across the firm annually. It also reported that 90% of users feel more confident when using the AI-assisted feature. She should cite these as expected benefits. AJ Yawn recalled users' eyes lighting up at the demo.